**Q: What was the design system project Brex finished with Claude Code, and how long did it take?**

Content designer Andy Reed used Claude Code, Anthropic's agentic coding solution, to integrate content guidelines into every component of Brex's design system. The project had sat on the backlog indefinitely, and he completed it in a few days. "It would have taken me probably weeks if not months doing it manually," Reed said. He drew the guidelines from internal style guides, accessibility standards and external best practices. According to Anthropic's October 2025 article on Brex, engineers and designers then had the guidelines embedded directly in their tools, which removed the need for constant cross-referencing and reduced errors.